**Generated code in the Anthropic SDK for Ruby**

The Anthropic SDK for Ruby (GitHub repository anthropics/anthropic-sdk-ruby) is mostly generated code. Its CONTRIBUTING.md explains that modifications made by hand are persisted between generations, though they may result in merge conflicts between those manual patches and the changes the generator produces. Two directories are exempt: the generator will never modify the contents of `lib/anthropic/helpers/` or `examples/`.